The same commissioner's speech can matter to one business and be irrelevant to another. A company operating under a consent decree wants to hear about such speeches, whereas one the agency has never heard of can disregard them. This contrast is how the cold-start-interview skill of the regulatory-legal plugin, published in Anthropic's claude-for-legal GitHub repository, makes its point that different companies calibrate regulatory materiality, meaning what deserves an alert, very differently.